The `!` prefix doesn't trigger shell mode when you type it from the Claude mobile app or the web in a Claude Code Remote Control session. Remote Control lets those devices drive a session that runs on your computer, but a line sent from them that begins with `!` is delivered to Claude as a message. As a result, you can't run `claude mcp login`, the command that gets an authorization link for a claude.ai connector, from your phone or browser. Run it in a terminal on the machine that hosts the session.